A small utility in an aquarium-maintenance app appends `.asResponse()` to any call so that it can record response headers. It worked for plain `client.messages.create()` calls. It breaks for two newer features: live answers from `client.messages.stream()` and a dosing calculator built on the beta helper `client.beta.messages.toolRunner()`.

In the Anthropic TypeScript SDK, `.asResponse()` belongs to `APIPromise`, the promise type that most methods return. Those two helpers return something else, so the method can't be called on them.

Each helper has its own route to the headers:

- **`client.messages.stream()`:** Call `.withResponse()` on the stream that it returns.
- **`client.beta.messages.toolRunner()`:** Use SDK middleware.

The utility therefore can't treat every call alike. It keeps `.asResponse()` for methods that return an `APIPromise`, switches to the stream's `.withResponse()` for live answers, and leaves the calculator's headers to middleware.